**Q: My latency results came back tagged "quality not checked". The responses got faster, so what's the caveat?**

The tag means your project has no eval, so nothing verified that Claude's answers stayed as good after the change. `/claude-api latency-optimize` tells you this up front: "No eval, so quality can't be checked. I'll label results 'quality not checked'." It also skips the question about how much quality may drop. A change is called a win only when an eval shows quality held and a measurement shows the wait fell on your workload, and that applies to caching, streaming and limits too. Until you have an eval, treat the faster setup as a proposal.